**Which TypeScript Vertex SDK release introduced `execution_identity`?**

I'm comparing versions of Anthropic's Vertex package before an upgrade and want to know where `execution_identity` for Managed Agents agents came in. We're on 0.20.0.

**Answer:** It arrived in the next release. Version 0.21.0 of the Anthropic TypeScript Vertex SDK, dated 2026-10-14, added `execution_identity` to Managed Agents agents as an API feature. The same release added native OpenTelemetry tracing, which matters for your upgrade: if your app registers a global tracer provider, the SDK creates spans with it, and requests get trace context headers from the global propagator. Pass `openTelemetry: false` to the client or set `ANTHROPIC_OPEN_TELEMETRY=false` if you don't want that tracing.